To decide quickly whether a paused Claude Managed Agents session deserves a larger budget, an owner needs to hear about the pause when it happens. Managed Agents has a webhook type devoted to the moment a session hits its budget and pauses. For any given budget value it fires no more than once. Its `data.type` is `session.budget_reached`.